Tool calls that can stop and ask for approval are what the `auto` permission policy brings to a Claude Managed Agents agent. Choosing it means the application's event loop must reply to those pauses, with `deny` if no one is watching and never with a blanket `allow`. In the PHP SDK, version 1.0.0 or newer, the policy is written `BetaManagedAgentsAutoPolicy::with()` and wrapped in the toolset's default configuration.

```php
use Anthropic\Beta\Agents\BetaManagedAgentsAgentToolset20260401Params;
use Anthropic\Beta\Agents\BetaManagedAgentsAgentToolsetDefaultConfigParams;
use Anthropic\Beta\Agents\BetaManagedAgentsAutoPolicy;
use Anthropic\Beta\Agents\BetaManagedAgentsWebFetchToolConfigParams;
use Anthropic\Beta\Agents\BetaManagedAgentsWebSearchToolConfigParams;

$toolset = BetaManagedAgentsAgentToolset20260401Params::with(
    defaultConfig: BetaManagedAgentsAgentToolsetDefaultConfigParams::with(
        permissionPolicy: BetaManagedAgentsAutoPolicy::with(),
    ),
    configs: [
        BetaManagedAgentsWebFetchToolConfigParams::with(enabled: false),
        BetaManagedAgentsWebSearchToolConfigParams::with(enabled: false),
    ],
);
```